**Troubleshooting: unexpected results in a Claude Tag DM**

These entries cover direct messages (DMs) with Claude in Claude Tag.

**Answers about the CRM or tracker are thin.**
Systems connected to a team channel belong to that channel and cannot be reached from a DM. Move the question to the channel that has the connection. In a DM, Claude has three things to draw on: your calendar, email, and files through your own connectors (the links from your Claude account to your tools); public channels that you name, which it searches; and whatever you supply as attachments, images, or pasted text.

**You are unsure what Claude can reach or do.**
Ask it in the DM. "What can you access from here?" covers access. "What do you know about me, and what sorts of things can you do for my work?" covers knowledge and capabilities.

**A correction you gave Claude is not helping your teammates.**
Check where you said it. A preference or correction saved in a DM shapes that DM only. Say it in a public channel and it helps everyone in that channel.

**Your morning brief is hard to skim or leads with the wrong things.**
The brief is a routine, meaning scheduled work, and you can revise it. Reply in the brief's thread with specific feedback. You might write "more scannable, always include links" for format, tell it whose messages come first and which routine posts to skip, or add a figure to track over time. Finish by asking Claude to update the routine with those changes.